**Federation rule checklist for flagged message reads**

A federation rule is how Workload Identity Federation gives a workload on Claude Platform an access token for reading Safety Case flagged messages with the beta Safety Cases API. Set the rule up as follows:

1. Create it in the Claude Console.
2. Give it the `flagged_messages:read` scope.
3. Match it to one exact workload identity.
4. Make sure its service account has the admin role.

The resulting token covers every workspace in its organization.